You have run the tool Claude asked for and hold its output. To hand it over through the Claude Messages API, take everything from your original request, add what Claude returned as an `assistant` message whose `content` is the response's `content` array, and finish with a `user` message wrapping the output in a `tool_result` block. The result is the second request of the tool loop, and its `messages` field reads:

```json
{
  "messages": [
    { "role": "user", "content": "What should I pack for Lands End today?" },
    {
      "role": "assistant",
      "content": [
        { "type": "thinking", "thinking": "", "signature": "EosnCkYICxIMMb3L" },
        {
          "type": "tool_use",
          "id": "toolu_01T1x1fJ34qAmk2tNTrN7Up6",
          "name": "get_weather",
          "input": { "city": "San Francisco" }
        }
      ]
    },
    {
      "role": "user",
      "content": [
        {
          "type": "tool_result",
          "tool_use_id": "toolu_01T1x1fJ34qAmk2tNTrN7Up6",
          "content": "Morning fog, then sun. High of 64°F, wind 15 mph."
        }
      ]
    }
  ]
}
```